**Writing the wrap-up for a Claude API cost project. Can the "savings achieved" line use the expected-savings figures from our plan?**

No. Expected savings and savings ceilings (the most each change could save) are planning numbers. Their job is to rank cost levers such as prompt caching, batch processing or a lower effort level, and to decide which ones deserve testing. The results are the measurements taken when each change is validated on your project's own workload, one change at a time, then kept or reverted. Fill the "achieved" line from those measurements. If a change hasn't been validated yet, show its figure as an estimate, visibly different from measured numbers. Validation runs spend real API money, so get approval for their expected cost before running them.